A board-game rules referee answers disputes through the Claude Messages API. Its author wants a line of text telling players what Claude is checking, and she planned to switch the option on once, at the start of each conversation.

The feature she needs is thinking titles, which are short status lines streamed while Claude reasons. It is enabled request by request, and each request has to meet three conditions:

1. The request streams.
2. `thinking.display` is `"titles"`.
3. The beta header `thinking-display-titles-2026-12-01` is included. Titles are in beta, so the header goes on every request, follow-up turns included.

With the Python SDK, all three appear in one call:

```python
import anthropic

client = anthropic.Anthropic()

with client.beta.messages.stream(
    model="claude-opus-5-6",
    max_tokens=16000,
    betas=["thinking-display-titles-2026-12-01"],
    thinking={"type": "adaptive", "display": "titles"},
    messages=[{"role": "user", "content": "Can a blocked player still trade cards?"}],
) as stream:
    for event in stream:
        if event.type == "thinking":
            print(event.thinking, end="", flush=True)
```